A cap of 16,384 tokens per turn applied to Anthropic's SWE-bench Pro coding runs of Claude Opus 5.5, Claude Sonnet 5.5 and Claude Fable 5.2. It cut off attempts as follows:

- Claude Opus 5.5: 2 at `xhigh` effort, none at `low`, `medium` or `high`.
- Claude Sonnet 5.5: none at `medium` or `high`.
- Claude Fable 5.2: 8 of 463 at `high`, none at `low`.

The Fable 5.2 attempts that were cut off count as failures. Truncation showed up only at higher effort settings.